An identifier can be well-formed and still be wrong, either because no such code exists or because it points to a different concept. To keep such SNOMED, CUI, MeSH, MedDRA and ICD identifiers out of extracted records, Anthropic's clinical-note-extract skill tells its extraction workers never to emit a code (Rule 4) and adds the orchestrator's validation pass. The skill's `failure-modes.md` numbers this problem 3 and calls it fabricated terminology codes.